`gcloud projects add-iam-policy-binding` is the gcloud CLI command for granting a role on a Google Cloud project. Used with `--role="roles/claude.user"` and a `serviceAccount:` member, it lets that service account call Claude Models on Google Cloud (Anthropic managed), the Anthropic-run Claude API reached through the project. Here `my-project-id` stands for your project ID:

```bash
gcloud projects add-iam-policy-binding my-project-id \
  --member="serviceAccount:my-app@my-project-id.iam.gserviceaccount.com" \
  --role="roles/claude.user"
```